`mcpdo connect` opens a connection to a Model Context Protocol (MCP) server in the experimental `mcpdo` client. It takes either the name of a catalog entry or an ad-hoc target. An entry comes from the default catalog, or from a read-only config file given with `--config`. An ad-hoc target is an HTTP/SSE URL or a stdio command.

```bash
mcpdo connect my-server                        # from the default catalog
mcpdo connect my-server --config ./mcp.json    # from a read-only config file
mcpdo connect https://example.com/mcp          # ad-hoc HTTP/SSE server
mcpdo connect node build/index.js              # ad-hoc stdio server
```